**Keeping the API key away from the browser container**

Your Claude API key and the conversation live in the code that makes the API calls, so place that code somewhere other than the container that holds the browser. This split has a consequence for the browser toolset (beta) in the Python and TypeScript SDKs: the browser no longer shares a filesystem with the toolset and counts as a remote browser. The toolset stays in your API-calling process whichever way you run it, through the SDK's tool runner or through `tool_result` in Python and `toolResult` in TypeScript.